Self-hosted Claude Managed Agents changed a name after release 0.15.0: what had been `cma-onprem` became `cma-server`. A Kubernetes deployment whose first install predates that change can hold on to its original object names across all upgrades by having `earlierNames: true` in the server values file. Two things fall outside the setting's reach, namely the image `cma-server-image` and the namespace `cma-server`.